**The opaque placeholder behind `secret_name`**

`secret_name` names the environment variable that a Claude Managed Agents `environment_variable` vault credential fills in the sandbox, and what it fills it with is an opaque placeholder. The real secret is swapped in at egress, after the request leaves the sandbox, under two limits. The request must go to one of the credential's allowed hosts, and the placeholder must be in the headers or body, since a URL path is never substituted. Responses come back to the sandbox unredacted, so a service that echoes request headers could reveal the secret; allow only hosts you trust.